`claude plugin eval` tests how a Claude Code plugin behaves, and two neighboring tools are easy to confuse with it. `claude plugin validate` looks at the plugin's files for syntax and schema errors rather than behavior. The skill-creator plugin runs a similar comparison for iterating on one skill inside a Claude Code conversation, and it stores cases in its own `evals/evals.json` format. The skill-creator plugin and `claude plugin eval` do not read each other's case files.